**Does it matter when in a session my agent asks the advisor for help? And should I be setting up caching for those calls?**

Timing affects input size. Every time the primary thread of a Claude Managed Agents (beta) session consults its advisor model, the advisor is sent the primary thread's conversation so far. A planning consultation near the start carries a short history, while a final review deep into a long session carries all of it and uses more input tokens.

Caching needs no work from you. Prompt caching on the advisor's side is automatic, and the `advisor` setting has just two fields when enabled, `type` and `model`, with no `caching` field. When estimating cost, remember that the price of a cache read differs by model.